**Design note: the parts of a self-hosted Managed Agents deployment**

In self-hosted Claude Managed Agents, a deployment is one or more servers, the database they use, and your sandboxes, which are the isolated workspaces where tools execute. Four connections describe the traffic:

1. Your applications call the server through the Managed Agents API.
2. Your workers poll the server for work.
3. The server writes its data to the database.
4. The server sends model calls to the inference provider you configure, which is the Claude API unless you change it.

The first three take place inside your network.

*Server.* The program `cma-server` serves the API and runs the agent loop. It stores agents, sessions, and the history of each session, and it contacts the inference provider each time the agent needs the model. Shell and file tools are never executed by the server.

*Workers.* That execution falls to workers, which pick up work from the server and run the agent's shell and file tools in your sandboxes. A worker takes one of two forms: an `ant beta:worker` command or an SDK worker.

*Database.* The required database is PostgreSQL 16 or later. The server can start without one, in which case its data lives in memory and is erased on restart.

*Console.* People reach the deployment through a webpage served at the server's address. They sign in through your identity provider, and from there they create agents and run sessions.